**What Explore and Plan agents keep**

Explore, Plan and any custom agent with `omitClaudeMd` omit project instructions, and for them the Claude Code engine retains only the instruction files of kind `managed`. An `AGENTS.md` supplied as a `project` file falls under that omission too, because it is handled like any project instruction file in position, framing, announcement and omission. The plugin that supplies `AGENTS.md` under the `project` kind is agents-md, built into Claude Code.